TikTok for Business, a Claude marketplace plugin that connects Claude to the TikTok Ads platform, lists six catalog tools among its 24:

```
catalog_get
catalog_feed_get
catalog_overview_get
catalog_product_get
catalog_set_get
catalog_video_package_get
```

Each of the six names begins with the prefix `catalog_` and ends with the suffix `_get`. Together they make up a quarter of the tools named on the plugin's listing.